**Three of us read our Claude ticket routing prompt and nobody found a problem. Can we skip testing and point live tickets at it?**

A read-through tells you little about how the prompt will perform. It's hard to know how well a ticket routing prompt works until you deploy it in a test production setting and run evaluations, meaning you run it on test cases and measure the results. Prompts often need testing and optimization before they are production ready.

Readiness is judged against success criteria and thresholds that you set beforehand. Example thresholds are 95 percent accuracy out of 100 tests, and a 50 percent average reduction in cost per classification compared with your current routing method. Compare your evaluation results with your own thresholds to see what still needs to change.